**MCP's counterpart to HTTP `Cache-Control: public` and `private`**

HTTP distinguishes shareable responses from per-user ones with `Cache-Control: public` and `Cache-Control: private`. The Model Context Protocol (MCP) applies that same well-understood distinction inside the protocol itself, so a result can state whether any cache may reuse it for any user or only the requesting user's client may keep it. The field that decides who may cache a response is `cacheScope`, with the values `"public"` and `"private"`. It was introduced by SEP-2549 (created 2026-04-09, status Final), which stands as a historical record of the accepted design.